The stop reason of a Messages API response decides what your code may do with structured outputs or strict tool calls from Claude Sonnet 5.6, so read it before the content. Three values matter:

* `end_turn`: the only value at which you use the JSON output.
* `tool_use`: the only value at which you run tool calls.
* `schema_enforcement_failed`: the response didn't match your schema, so discard it and retry, with a limit on the number of attempts.

Amazon Bedrock reports the third case as an error.